Building a bot, an AI notetaker or other automated AI processing for Zoom meetings calls for something other than the Zoom Meeting SDK. The partner-built Zoom plugin for Claude, in Anthropic's knowledge-work-plugins repository, marks this as important in its Meeting SDK reference on AI Companion: that SDK serves human use cases only, and bots and AI notetakers are unsupported. For bot or automated AI work, the plugin's reference points to rtms.